**Code Mode and telemetry settings in Claude Code 2.1.329**

Code Mode in Claude Code, in which code makes tool calls, could be turned on alongside OpenTelemetry events and metrics as of version 2.1.329 (November 19, 2026). Each tool call the code makes sends its events. Tracing is the exception and still keeps Code Mode off. The release also changed Code Mode to start when telemetry, nonessential traffic or feature flags are turned off, and an administrator can keep it off in managed settings.